**Making clear that someone else wrote these words**

A result that hands Claude another party's writing should also say whose it is. If a tool passes on a message from an unknown correspondent, the code that builds the result can state that the content is an outside sender's email body. Prompt injection remains possible afterward, only less likely. Stating the origin of third-party text is one of the risk-lowering practices for async tools on the Claude Messages API, where results can arrive long after their calls.